The `vod_channel_videos` scopes in Zoom Events apply to the videos inside a Video On-Demand (VOD) channel. According to the granular OAuth scopes reference in the Zoom plugin of Anthropic's knowledge-work-plugins repository, List VOD channel videos uses `zoom_events:read:list_vod_channel_videos`, Add VOD channel videos uses `zoom_events:write:vod_channel_videos`, and Delete VOD channel video uses `zoom_events:delete:vod_channel_videos`. Each is also listed with `:admin` on the end, as in `zoom_events:write:vod_channel_videos:admin`.